Midway through a debugging conversation, the remaining steps may turn out to be simple enough for a cheaper setting, or hard enough for a more thorough one. Claude Fable 5.1 and Claude Opus 5.5 both let a Claude API application adjust effort at that point, and the prompt cache survives the adjustment. The mechanism is a per-message `output_config`.